**Finishing a failed `claude purge` in Claude Code**

`claude purge` removes the local state Claude Code holds for a project. If it prints `Couldn't delete`, completing the job takes two steps, in order. First, go through each listed item and fix the cause or follow the instructions shown for it. Second, run the same command again. Add the project's path if the project was picked from the interactive list. A purge that failed on a version before v2.1.339 also needs manual deletion of listed paths inside `~/.claude/projects/`, `~/.claude/tasks/`, `~/.claude/debug/`, or `~/.claude/file-history/`.

```bash
claude purge ~/work/my-repo
```